**Why `config.budget_tokens` does not work in the Python Agent SDK**

Dot access succeeds on some Python Agent SDK values and not on others. Reading `msg.result` from a `ResultMessage` works, as does reading attributes of an `AgentDefinition` or a `TextBlock`, because these classes are decorated with `@dataclass`. A `ThinkingConfigEnabled`, `McpStdioServerConfig` or `SyncHookJSONOutput` value is only an ordinary dict once the program runs and requires square brackets. That second group is defined with `TypedDict`.

```python
config["budget_tokens"]  # correct: key access
config.budget_tokens     # wrong: a dict has no such attribute
```